**Does the spawned CLI need its own Node.js?**

A developer containerizing a Python agent built on the Claude Agent SDK does not have to add Node.js just for the `claude` CLI subprocess that the SDK starts. The same holds for the CLI spawned by the TypeScript SDK, although that SDK itself runs on Node.js. The exception to remember is that certain installs require Claude Code to be installed natively as a separate step. For most installs, both SDKs bundle a native Claude Code binary.